**Do you have to vouch for everything made with AI?**

People use AI for many reasons, and the choice of whether to stand behind a particular output belongs to the person sharing it. Someone passing along an article summary can say that Claude produced it on request and ask readers to "read it with discernment." That short note sets expectations for the audience while leaving the sender free to decide how much review the task gets. It is a form of AI diligence statement, and like the rest of AI Fluency it is meant to put you in the driver's seat.